Lavender and Silver are the third and fourth colors listed for Midnight Galaxy, a theme in the theme-factory skill of Anthropic's anthropics/skills repository. Lavender, hex code `#a490c2`, is labeled the "Soft accent color". Silver, hex code `#e6e6fa`, is assigned to "Light highlights and text". They join Deep Purple and Cosmic Blue in the theme's four-color palette.